Only the guides at a walking-tour company should get the new itinerary plugin in Claude Enterprise, not the office staff. The developer has searched the plugin and marketplace endpoints for a list of teams and found none.

The Plugins API handles the access itself through installation settings, which say who can use an organization-owned plugin and can be set for the whole organization or for one group:

```
POST /v1/organizations/plugins/{plugin_id}/installation_settings/{target}
```

The group's identifier comes from a different place. Installation settings refer to a group by an ID with the `rbac_group_` prefix, and the group endpoints of user management supply those IDs. The developer looks up the guides' group there, takes its `rbac_group_` ID, and uses it to target that group in the installation setting. The `POST` accepts an Enterprise Admin API key with the `write:plugins` scope.